**Why comments may seem to be missing from a Claude deck or design**

Tabbing through a Claude Slides deck or a Claude Design design with comment mode off won't reach anything on the artifact that opens a comment. Comment mode, which you switch on with the "Comment" button in the artifact panel's header, has to be active first. Then every comment shows up on the artifact as an item carrying its author's name, and those items go away again outside the mode. They are called markers.